**When the request says "keep it cheap"**

A user who asks for a low-cost agent, or says not to use workflows, should get a Claude Managed Agents (beta) agent that cannot start workflow runs, since every agent in such a background run uses tokens. Silence in the configuration will not achieve this: on the `multiagent_20261001` type, dynamic workflows are active by default. The `multiagent` block has to state the choice by including `workflows: {"type": "disabled"}`. Changing that value to `{"type": "enabled"}` turns them on later.